**The starter file for a new skill in anthropics/skills**

Anthropic's GitHub repository anthropics/skills contains its implementation of skills for Claude. The repository's README defines skills as folders of instructions, scripts and resources that Claude loads dynamically to improve performance on specialized tasks. Each skill is self-contained in its own folder, which holds a file named `SKILL.md`.

The repository includes a starter version of that file at `template/SKILL.md`. Its full contents are short:

```markdown
---
name: template-skill
description: Replace with description of the skill and when Claude should use it.
---

# Insert instructions below
```

The template has two parts. At the top is YAML frontmatter, a block of key and value pairs set off by one `---` line above and another below. Exactly two fields appear in it, `name` and `description`. After the closing `---` comes the Markdown body, which in the template is only the placeholder heading "# Insert instructions below".

Both frontmatter values are placeholders. The `name` field holds `template-skill`. The `description` field holds a sentence addressed to the skill's author, and it asks for two things: a description of the skill, and a statement of when Claude should use it.